**I adopted the recommended coverage wording for code review on Claude Opus 4.8. Since it's recommended, can I skip testing and ship it?**

Validate it first. Take a subset of your evals or test cases, run the Claude Opus 4.8 review prompt against it, and check whether recall or F1 score really improves. Recall is the share of real bugs that get reported, and F1 score combines recall with precision, the share of reports that are real bugs. Then iterate: adjust the wording, rerun the subset, and compare. This applies to any prompt change in the harness, whether you are asking for full coverage or defining a concrete reporting threshold for a single pass.